Your café's supply-ordering agent is taking a screenshot when a vendor's price list finishes saving, and you need to know what to return. With the browser use tool (`browser_toolset_20260801`), keep the call's normal content: the image plus a text block such as `Screenshot captured.` Then add a `browser_state` block holding the full tab inventory and the completion, under the `download_id` you assigned at the start:

```json
{
  "type": "browser_state",
  "tabs": [
    { "tab_id": "tab-2", "title": "Pricing", "url": "https://example.com/pricing", "active": true }
  ],
  "state_changes": [
    {
      "type": "download_completed",
      "download_id": "dl-1",
      "url": "https://example.com/pricing/price-list.csv",
      "path": "/home/user/downloads/price-list.csv",
      "size_bytes": 48213
    }
  ]
}
```

The API renders it, so Claude reads `Screenshot captured.`, a blank line, and then a line like this:

```text
Download completed with download_id: dl-1, URL: "https://example.com/pricing/price-list.csv". Saved to "/home/user/downloads/price-list.csv". Size: 48213 bytes.
```

Include `path` only if another tool in that environment can read the file there.